**Approval shortcuts**

Approval shortcuts in Claude Desktop are the keys that answer an approval card. Version v6.6395.0 (2026-11-17) changed them to need a second press when keyboard focus is outside the card. The first press only moves focus to the button. To confirm, press the same key again after a moment.